**Cloud calls that a newer Agent Proxy may let through**

AWS writes and secret reads that a self-hosted Agent Proxy for Claude Code refuses today can be allowed by a later proxy version. The risk applies both to an in-place update and to a freshly set up proxy, so the safeguards come first: narrow the permitted hosts and the grants of the proxy's cloud identity down to the needs of the proxy and its sessions, and also set the variable that blocks dangerous cloud calls. The warning concerns proxies whose secrets file contains an `identity:` entry, which is where those hosts are limited.